**Input-token reductions belong between conversations**

Input-token reductions on the Claude API, such as trimming a prompt, deferring tool definitions or narrowing what a tool returns, are edits to `system` or `tools`. Their proper timing is between conversations, not partway through one. The reason lies in prompt caching: changing the tools, or editing anything already sent, can restart the cache. A conversation in progress should keep its configuration steady.